**What MCP prompts are**

Prompts are one of the three building blocks of a Model Context Protocol (MCP) server, alongside tools and resources. A prompt is a reusable, structured template that defines the inputs it expects and the pattern of interaction that follows. Server authors use prompts for two purposes: to supply parameterized prompts for a domain, and to showcase how the server is best used. "Plan a vacation" on a travel server is one example.